**Q: I've built a few payment integrations and I'm looking at Saily's eSIM plugin for Claude. Is there a supported protocol for buying directly over REST?**

Yes, and it is called the Machine Payment Protocol, abbreviated MPP. The Saily MCP (Model Context Protocol) server supports MPP for direct REST-based purchases. Saily is an eSIM store that offers mobile data plans for travel across 190+ countries, and its Claude marketplace listing names MPP alongside other ways to buy. Agents can complete purchases with Shared Payment Tokens (SPT) via Stripe's agentic commerce infrastructure, or users can be redirected to the Saily website to finish checkout themselves. The mechanism that the listing ties to REST-based purchases is MPP.